"The human in the loop" is a role that the Claude Academy course AI Fluency for students emphasizes. It means maintaining agency, judgment, and responsibility while working thoughtfully with AI systems. The course also teaches each learner to create a personal AI collaboration policy.